Four commands make up the work a developer must implement to let Claude 4 and later models edit files: `view`, `str_replace`, `create` and `insert`. All four need a handler, because Claude supplies only the request and the application performs the operation. These commands belong to version `text_editor_20250728` of Claude's Text Editor Tool, and the tool use requests carrying them arrive labeled with the tool name `str_replace_based_edit_tool`. That name applies to this version only; earlier Claude models on `text_editor_20250124` send `str_replace_editor`.